A dynamic workflow is resumable within the same session. This Claude Code feature (v2.1.154 or later, bundled with `claude-agent-sdk` 0.2.90 and up) runs a JavaScript orchestration script, and on a relaunch the agents that already completed return cached results. The other two Claude Agent SDK approaches respond to an interruption differently: for a single agent the turn restarts, and for subagents spawned by a lead agent the turn restarts as well.